**My understanding is that translating with PDF.net in Claude keeps the document's layout instead of handing back a wall of plain text. Have I got that right? And can it tidy up my files too?**

Yes on both counts. The listing for the PDF.net plugin in the Claude marketplace says it will "Translate full documents while keeping the layout," so translation applies to the whole document and its arrangement on the page is retained. For tidying, the plugin organizes your pdf.net library into folders. That library is the set of files you keep in pdf.net, and the plugin connects to it directly from Claude.